# Preparing a Team for Multiplayer AI

Claude Academy's course "Building Effective Human-Agent Teams" addresses multiplayer AI, in which AI agents are brought into a team's work alongside its people. The course names four principles of healthy human-agent teams: clear roles, a written north star, gradual release, and the right information access. Its organizational checklist lesson asks learners to apply these principles and to identify the team norms that help agents support the team effectively.

The lesson's first piece of advice concerns timing. A team should take an honest look at how ready it is before it brings in multiplayer AI. Knowing where the team currently stands helps it plan a successful multiplayer AI launch in the organization.

Readiness is assessed through five questions:

1. Is what people and agents need open and searchable?
2. Is it written down who owns what, agents included?
3. Does every teammate, agents too, have the tools for the job?
4. Can an agent's key work be checked before a person sees it?
5. Is there a written north star everyone can point to?

The north star appears in both lists, once as a principle and once as a readiness check. The term refers to a clear goal for the team, and the check has two parts: the goal is written, and everyone can point to it. The course explains the cost of skipping it in terms of initiative. When a clear goal is missing, neither the people nor the agents on the team can be proactive about what is needed next.